**Did a quick start on regulatory-legal, and some outputs feel off. Can I fix that without reinstalling?**

Yes. The quick start's closing message in the regulatory-legal plugin's cold-start-interview skill says that output which feels off usually traces to a default you should tune, and that the skill producing it will tell you which one. Two commands let you change the setup. To do the whole interview at any time, run:

```
/regulatory-legal:cold-start-interview --full
```

To redo a single part, run:

```
/regulatory-legal:cold-start-interview --redo <section>
```

The values that quick start fills with defaults include the materiality threshold, digest cadence and policy library structure. The plugin belongs to Anthropic's `anthropics/claude-for-legal` repository.